# Choosing how many prompt cache breakpoints to set

Prompt caching on the Claude Messages API lets a request reuse a previously processed prefix of the prompt. A cache breakpoint is a `cache_control` marker placed on a content block, and a prompt can hold up to 4 of them.

**Start with one.** A single breakpoint covers most applications. The cache is written only at the marked block, so mark the last block that is identical in every request, and later requests read that one entry. When a timestamp or the incoming message follows the static content, the breakpoint stays in front of it. Marking the varying block is safe, but each request then writes a new entry that nothing ever reads.

**Add more only for one of three reasons:**

- A conversation has grown until the breakpoint sits 20 or more blocks beyond the most recent cache write, which leaves the earlier entry outside the lookback window.
- Parts of the prompt change on different schedules. System instructions that seldom change and RAG (retrieval-augmented generation) context that is replaced daily can each take a breakpoint.
- You want explicit control over what is cached in order to optimize cost.

**Use all four for layered prompts.** One layout marks the tools, the instructions, the RAG context and the conversation history. It suits RAG applications with large document contexts, agents that use several tools, long-running conversations that have to keep their context, and applications that tune each part of the prompt separately.

Price plays no part in the count. Breakpoints are free, and the bill depends on tokens written to the cache, tokens read from it, and uncached input tokens.